**The "Manual" permission mode in Claude Code**

"Manual" is the name that Claude Code 2.1.200 gave to the permission mode previously called "default". The new name was applied across the CLI, the `--help` output, VS Code and JetBrains. It can be selected with a command-line flag:

```
--permission-mode manual
```

or with a setting:

```
"defaultMode": "manual"
```

Both forms are accepted alongside the older value `default`, which remains valid.